A construction firm is setting up a release pipeline for its estimating plugin, and the version it wants served is blocked by its content scan. With the Plugins API on Claude Platform, members can lose a plugin that is not yet pinned after an upload, so the order matters. During setup, take the first case that fits:

1. **Another stored version has the wanted content:** check that version's scan.
2. **The plugin is unpinned and the scan does not withhold its served version:** complete the setup with the served version, then upload the new version through the steps for each new build.
3. **Anything else:** upload a new version and check its scan. If the result is the same and nothing remains to change in the files, contact support and do not upload again.

The version moved to becomes the one the firm wants served.